For market intelligence on apps in the App Store and Google Play, the Claude marketplace lists a plugin that pairs an MCP server with six research skills. The server is the route by which the store data reaches Claude. Both the plugin and its server carry the same name: the plugin is ASOSpy, and it works through the ASOSpy MCP server.